The README of gopls-lsp, the Go language server plugin for Claude Code in Anthropic's claude-plugins-official repository, gives two installation instructions. The first is to install gopls using the Go toolchain:

```bash
go install golang.org/x/tools/gopls@latest
```

The second is to make sure that `$GOPATH/bin` (or `$HOME/go/bin`) is in the PATH.